**First attempt at prompt caching with curl. Should the user's question be marked too, or only the big instructions that every call shares?**

In Anthropic's cURL example for the Claude Messages API, only the big shared prompt is marked. It goes in `system`, written as an array with one text block that carries `cache_control`. The user turn in `messages` is a plain string with no marker:

```bash
curl https://api.anthropic.com/v1/messages \
  -H "Content-Type: application/json" \
  -H "x-api-key: $ANTHROPIC_API_KEY" \
  -H "anthropic-version: 2026-10-21" \
  -d '{
    "model": "claude-opus-5-6",
    "max_tokens": 16000,
    "system": [
      {"type": "text", "text": "<large shared prompt...>", "cache_control": {"type": "ephemeral"}}
    ],
    "messages": [{"role": "user", "content": "Summarize the key points"}]
  }'
```

That layout follows the placement rule: `cache_control` belongs on the last block of the stable prefix, the part of the prompt that repeats unchanged. Here the shared system text is that prefix.